# Worked example, part of a team setup: workspace, service account and GitHub issuer

A research team wants its GitHub Actions workflows to act in a Claude API workspace with no stored credential. With the Anthropic Terraform provider, the setup starts from a workspace, a service account, a membership that joins them and an issuer. An organization admin applies it after `ant auth login --profile admin --scope org:admin`.

```hcl
resource "anthropic_workspace" "research" {
  name = "research"
}

resource "anthropic_service_account" "ci" {
  name        = "research-ci"
  description = "Deploys the research team's agents from CI."

  lifecycle {
    create_before_destroy = true
  }
}

resource "anthropic_workspace_service_account" "ci" {
  workspace_id       = anthropic_workspace.research.id
  service_account_id = anthropic_service_account.ci.id
  workspace_role     = "workspace_developer"
}

resource "anthropic_federation_issuer" "github" {
  name       = "github-actions"
  issuer_url = "https://token.actions.githubusercontent.com"
}
```

The `lifecycle` block matters on a rename. Changing the account's name replaces the account, and the API refuses to archive the old one as long as a federation rule points at it.

The issuer is GitHub's OIDC issuer, and its signing keys are obtained through OIDC discovery. An organization that already has a GitHub Actions issuer should not get a second. Import the existing one and give `name` the value it already has. Should that issuer back a rule with the `org:admin` scope, later edits to the issuer happen in the Claude Console.

A fifth resource, `anthropic_federation_rule`, completes the setup. Through it, a workflow run trades its OIDC token for a short-lived access token that acts as the service account in the workspace.